Five engineers at a game studio have each added instruction folders for Claude to a shared repository. The list now reads `testing-levels`, `dialogue-review` and `export-assets`. In meetings, people misremember whether a folder starts with its verb or its noun, and searches come up empty.

Each folder is an Agent Skill, and each of those naming styles (gerund, noun phrase, action-oriented) is acceptable by itself. The trouble is the mixture: Anthropic advises against inconsistent patterns within one Skill collection.

Choosing a single pattern, such as `testing-levels`, `reviewing-dialogue` and `exporting-assets`, brings four benefits. Skills become easier to mention in documentation and conversation, their purpose is clear from the name, many of them can be organized and searched more easily, and the library stays professional and cohesive. The change goes in the `name` field of each `SKILL.md`.